A connection to api.pagespool.com is made by a component called "Pagespool for genxword". It is one of two items included in a Claude marketplace plugin from Pagespool, the other being "crossword-puzzle-maker". The plugin that bundles this pair, and that lets a user ask Claude for a crossword sheet to print, is Crossword Puzzle Maker.